With a sales team pilot starting tomorrow, an identity administrator must give Claude access to Outlook and Teams, and he wants to know what to register and whether anything involves waiting. The company deploys Claude Desktop on third-party inference.

The two Microsoft 365 connectors ask for different preparation. The remote connector, hosted by Anthropic, requires one desktop client app registration that the organization owns, tenant consent to Anthropic's connector app, and allowlisting with Anthropic. Allowlisting takes two to three business days. The local connector, built into the desktop app, needs one dedicated public client app and no allowlisting with Anthropic.

Given his deadline, the local connector avoids the allowlisting wait. If he prefers the remote connector, he has to leave two to three business days in the schedule for that step.